With Claude Sonnet 5.6, a request for a direct answer can lead to mistakes in multistep calculations. This matters when steering adaptive thinking, the Claude Platform feature where Claude determines per request whether to reason. To make Claude Sonnet 5.6 think less, begin the conversation with the system prompt text given in that model's prompting guide.